**What happens when an MCP client sends a request without a token**

A client that has no access token yet simply attempts its MCP request unauthenticated. That attempt is the opening move of the example discovery flow in the 2026-07-28 Model Context Protocol (MCP) specification. The MCP server rejects it with the status `401 Unauthorized`. Sometimes the rejection carries a `WWW-Authenticate` header and sometimes it does not. MCP clients must be able to parse that header and respond appropriately to the 401.